**At what point does a tunneled MCP request get decrypted?** Trying to follow one tool call through our Claude Enterprise MCP tunnel.

At your proxy. The call makes three hops:

1. Tool arguments travel from the member's app to Anthropic through Anthropic's content delivery network (CDN), the same as any Claude request. Results return the same way.
2. Anthropic sends the request across the CDN again, and it reaches your proxy through the connection that your tunnel client opened. A TLS session from Anthropic to the proxy encrypts this hop.
3. The proxy decrypts the request and forwards it along a route to the MCP server.

On that third hop, an `http://` route carries the request unencrypted.